`x-mcp-header`, the annotation that exposes a tool parameter as an `Mcp-Param-{Name}` HTTP header, cannot be placed on every property. Model Context Protocol (MCP) SEP-2243, created 2026-02-04 for the Streamable HTTP transport, says a server MUST reject a tool definition that puts it on a property with `"type": "array"`, `"type": "object"` or `"type": "null"`. A server MUST also reject a definition that puts it on a nested property, meaning a property inside an object. The SEP is Final, and the current MCP specification is the authority for requirements.